Apple Notes may need a different structure than a normal file output, so a user asking Claude to write a note should give formatting instructions. Three requests help: HTML breaks for spacing between lines and sections, abbreviations to keep the note brief, and priority for quick-reference information so it is easy to view on mobile. A prompt can say: "To ensure correct formatting in my notes, use HTML tags to create natural line breaks."